A postdoc in a neuroscience lab uses AI daily in her research, and colleagues from neighboring labs keep asking how she does it. She would like a structured way to teach them and to talk with scientists who work on these tools.

Anthropic's Claude campus program has a track for this: PhD students and postdoctoral researchers using AI to advance research can apply to lead Claude Science workshops for fellow researchers. A selected leader heads a campus community of AI-native PhD scientists and postdocs. She would organize Claude for Science workshops and join speaker events with Anthropic's math and science teams. The role also includes engaging with Anthropic scientists on workshops and research, and building expertise on how AI is changing science fields. For this track Anthropic looks for scientists actively using Claude in their research. The program is closed for Fall 2026.